**Testers keep asking whether our live agent view has crashed. It runs Claude Sonnet 5.5 with adaptive thinking. What do I change in the request and in the UI?**

The model's longer notes between tool calls come back as progress-update `thinking` blocks, which are empty by default. Two changes make them visible.

In the request, set `display` to `"updates"` inside `thinking` (the field is `display_` in Ruby and `Display` in C# and Go), and send the beta header:

```text
anthropic-beta: thinking-display-updates-2026-08-18
```

In the UI, render every `thinking` block that has text, alongside the `text` blocks. Users then see a summary of each note. This setup applies to adaptive thinking only: with the `between_tools` thinking type, the blocks already hold summaries and `display` returns a 400 error.